An attestation, a person's recorded statement about a security control, is the starting point for testing a scheduled Security posture integration with the Compliance API. The Activity Feed has no such activities for an organization until an attestation is made or changed, so someone attests to a control first. The developer then runs the read loop, which pages through `GET /v1/compliance/activities` and stores activities with new `id` values, repeating it until the resulting `org_security_control_attestation_updated` activity is stored.